A support manager at a software company says that her agents need somewhere to keep notes for each customer conversation, and that the notes must still be there after an agent switches between conversations. She asks a developer whether this is a recognized pattern in Zoom Contact Center.

It matches one of the high-level scenarios in the `build-zoom-contact-center-app` skill, part of the partner-built Zoom plugin in the anthropics/knowledge-work-plugins repository. The scenario is an agent side-panel app that stores notes per `engagementId` and survives context switching.

The skill's scenario list also includes browser chat/video campaigns launched from web tags, and a native mobile customer app for chat, video or scheduled callback. The developer can find details on these in the skill's file `scenarios/high-level-scenarios.md`.